The hero total, every table, the bars and the drill-downs in a Claude Code usage report are drawn automatically by the page's own JavaScript, which works from a single embedded JSON blob. Claude supplies that blob by taking the complete output of the `analyze-sessions.mjs` analyzer and swapping it in for the existing contents of one element. In the template of Anthropic's session-report skill, that element is `<script id="report-data" type="application/json">`.